Custom tools are the Claude Managed Agents primitive that the launch-your-agent skill chooses when an agent must trigger something in the founder's own product. A custom tool is an entry in `tools[]` marked `type: custom`, and it is submitted as part of agent creation. Its results come back through the `user.custom_tool_result` event. The skill also adds a note about the tool to the founder's interface plan and shows it on the Tools card.